Sending first-party Claude API request bodies to Amazon Bedrock without reshaping them became possible in research preview on April 7, 2026. The requests go to `/anthropic/v1/messages` and are handled on infrastructure that AWS manages, with zero operator access. When the preview opened, the region was `us-east-1` and getting in meant contacting an Anthropic account executive. This way of reaching the Messages API is named Claude in Amazon Bedrock, also identified as `bedrock-mantle`.